Reaching PubMed, UniProt, or other research sites from a Cowork task with Claude Science, Claude's beta research toolset, takes two changes by an organization Owner. The Owner enables the **Allow network egress** setting under **Organization settings > Capabilities**. After that, the Owner opens **Organization settings > Claude Science** and adds the wanted sites from **Science sites**. The consequence is worth weighing first: each site joins the organization's list of allowed domains, Claude becomes able to send it data, and some sites can forward what they receive to others.